**Which Claude use case should a nonprofit try first?**

When choosing between a use of Claude that improves productivity across teams and one that serves a single department, a nonprofit begins with the cross-team option and brings in department-specific cases later. That broad starting point is called a horizontal productivity win. The sequence is a recommended action in Phase 2, Activation, of the Claude for nonprofits admin guide, the phase devoted to first users and early wins.